`ids` is an optional list-of-strings argument of the `anthropic_beta_workspaces` data source in the Anthropic Terraform provider. It limits the results to the Workspaces with those IDs and takes at most 100 of them. The filter does not override `include_archived` or `include_default`, which still decide whether archived Workspaces and the organization's default Workspace appear. IDs of Workspaces that the caller can't list are left out. An empty list matches nothing, so this setting returns no Workspaces:

```hcl
ids = []
```